A lever change, such as a new model or a new effort level, can silently convert a healthy prompt cache in a Claude app into a cost regression. The extra spend is misleading because it looks like model behavior. For that reason, cache health is re-verified after every step of the model × effort walk (the search across model and effort combinations), and not just when the app is first set up.